**First time setting up permissions for the `/v1/sessions` routes on Claude Platform on AWS. What's the list of IAM actions I should know?**

There are six, under the `aws-external-anthropic` service prefix. Four of them map to exactly one route:

- `CreateSession` authorizes `POST /v1/sessions`.
- `ListSessions` authorizes `GET /v1/sessions`.
- `ArchiveSession` authorizes `POST /v1/sessions/{id}/archive`.
- `DeleteSession` authorizes `DELETE /v1/sessions/{id}`.

The remaining two span many routes. `GetSession` covers reads of a session and its events, resources and threads. `UpdateSession` covers `POST /v1/sessions/{id}` along with writes to an existing session's events, resources and threads. Archiving a session and deleting it are separate actions, so a policy can treat them differently.